**Q: The clickable theory-of-change diagram from Claude is great, but my grant proposal needs paragraphs. Do I have to rewrite everything by hand?**

You can hand the first pass to Claude. Ask it in the same chat to write the narrative version of the diagram. Claude turns the boxes, which are the stages from inputs through outcomes to impact, and the arrows connecting them into paragraphs of prose. That text gives you a starting draft for the logic model section of your next proposal. It is a draft built on Claude's reading of your program, so check the assumptions in the diagram against your own understanding and edit the paragraphs before submitting them.